**How to cancel a task and confirm the cancellation (MCP SEP-1686)**

These steps follow SEP-1686, the Model Context Protocol (MCP) proposal created on 2025-10-20 and preserved as a historical record of the experimental tasks feature in the `2025-11-25` specification. The current specification holds the authoritative requirements. A task tracks the execution of a request that a requestor (client or server) sent to a receiver.

1. Find the JSON-RPC request ID of the task-augmented request. Cancellation refers to that ID.
2. Send `notifications/cancelled` for it. You MAY do so at any time during execution, including while the task is in `input_required`, the status of a task waiting for your input. In that case the receiver SHOULD also disregard pending responses to the associated requests.
3. Expect a best-effort stop. The receiver SHOULD move the task to `cancelled` immediately and cease processing, but notifications are asynchronous, so the halt may lag. If the task had already reached `completed`, `failed`, `cancelled` or `unknown`, the receiver SHOULD ignore the notification.
4. Keep polling, which you SHOULD do because a notification brings no confirmation of receipt:

```json
{
  "jsonrpc": "2.0",
  "id": 3,
  "method": "tasks/get",
  "params": {
    "taskId": "786512e2-9e0d-44bd-8f29-789f320fe840",
    "_meta": {
      "modelcontextprotocol.io/related-task": {
        "taskId": "786512e2-9e0d-44bd-8f29-789f320fe840"
      }
    }
  }
}
```

5. Pace the polls. A `tasks/get` response MAY carry `pollFrequency`, a suggested interval in milliseconds, and you SHOULD respect it when present. A value of `5000` means five seconds.
6. Stop when `status` reads `cancelled`. If that does not happen within a reasonable timeframe, you MAY assume the cancellation was not processed.